**`no_award` and `rebid` decisions**

`no_award` and `rebid` are two of the four values of `decision` on a selection record in Anthropic's claude-for-manufacturing plugin; the others are `award` and `split_award`. The supplier-bid contract says that either value gives the `quote-build` skill no sourced line. The outside-processing line stays as it would have been without the sourcing event, and it says that the event is open.

```yaml
decision: rebid
```